After a warehouse-robotics company ported its reporting tool from Python to Go, the count of Claude Managed Agents sessions dropped sharply. No errors appeared, and the loop looked like a faithful translation.

The two Anthropic SDKs hand back lists differently. Every SDK has an auto-paginating iterator that follows the `next_page` cursor for Managed Agents (beta) lists, but only Python and TypeScript let you iterate the list result directly. This Python loop crosses page boundaries by itself:

```python
count = 0
for session in client.beta.sessions.list():
    count += 1
```

In Go and the other SDKs, the iterator comes from a separate method, and iterating the plain list result yields a single page. The ported tool looped over the result of `client.Beta.Sessions.List`, so it counted only one page. Switching to the Go SDK's separate auto-paginating method makes it walk the whole list.